A `ConfigChange` hook in Claude Code, which runs when a configuration file changes during a session, doesn't always run once per file. When several skill, command, or agent files change together, as happens when you switch Git branches, the hook can run a single time for the whole group. In that case the `file_path` input field names either one of the changed files or the folder that contains them.